**How can I clear what Claude Tag has stored for one Slack channel without deleting the channel?**

An Owner can remove the channel's scope, which is the channel's entry and settings in Claude Tag. Open the channel's page, open the **⋯** menu, and choose **Remove this scope**. Claude Tag then deletes the channel's sessions and transcripts recorded up to that moment, its memory, its routines, and the artifacts published from it.

Check for active work first, because threads still in progress are included in the deletion. The Slack channel itself is unchanged. Removing the scope also doesn't take Claude out of the channel, so it can respond again when tagged; run `/remove @Claude` first if you want it to stop.